Where can an application get live previews of an agent's response text from Claude Managed Agents? Four platforms offer them: Claude Models on Google Cloud (Anthropic managed), Claude Platform on AWS, Amazon Bedrock, and the Claude API. On every one of these the capability is in beta. It is called event deltas, and the beta header that covers it is `managed-agents-2026-04-01`.